**Legacy ZDR: availability by Covered Model**

Legacy ZDR, Anthropic's legacy zero data retention arrangement for the Claude API, applies a rule to Covered Models (models that otherwise require 30-day retention) that depends on the model:

| Model | Rule under Legacy ZDR |
|---|---|
| Claude Fable 5.2, 5.1, 5 | Not available unless expressly authorized by Anthropic |
| Claude Mythos 5.2, 5.1, 5 | Not available unless expressly authorized by Anthropic |
| Claude Opus 5.6 | Depends on whether the organization is eligible |

Having the arrangement is therefore not enough by itself to use these models with zero retention.